**Does this endpoint always give back a file?**

*I assumed a session "resource" in Managed Agents just meant a file, so my parser expects a file object from the Claude API's Get Session Resource call. Is that safe?*

No, a file is only one of three possibilities. The beta endpoint `GET /v1/sessions/{session_id}/resources/{resource_id}` returns one of these object types:

- `BetaManagedAgentsGitHubRepositoryResource`
- `BetaManagedAgentsFileResource`
- `BetaManagedAgentsMemoryStoreResource`

Your parser should handle all three: a GitHub repository, a file, and a memory store attached to the session. In the documented example response, which shows a repository, the `type` field has the value `"github_repository"`.